**You sent the header, yet the API still asks for it**

Your code sets the beta value, and the Claude API's 400 about a thinking block "bound to a different conversation" keeps requesting it. The header didn't arrive, and a library or proxy may have taken it off the request. The API appends its request only when the beta header was absent, on models with preserved thinking such as `claude-mythos-5-1`. The appended sentence is: "That setting requires the `thinking-binding-controls-2026-08-01` value in the `anthropic-beta` header."